How you bring in a new certificate authority (CA) for an MCP tunnel in Claude Enterprise depends on why setup refused the old one with `the CA that you supply is not usable`:

* **It can't issue a server certificate for the full 90 days:** Replace your own CA. When it's the CA in use, leave it unrevoked at this point.
* **Some other reason:** The new CA goes onto the tunnel first, and you supply it afterward.

For a first install on Helm or Docker Compose, go back through the certificate setup step called **Your own CA**.